**End-to-end evaluation in the Claude Cookbook RAG guide**

The end-to-end evaluation in the Claude Cookbook's Retrieval Augmented Generation guide (July 2, 2024) uses a Claude model as a judge, which was Claude 3.5 Sonnet in the recorded run. For each question, the judge compares the pipeline's Generated Answer with a reference called the Correct Answer. It puts its reasoning in `<explanation>` tags and a true or false verdict in `<is_correct>` tags, and wraps both in `<content>` tags:

```xml
<content>
<explanation>The Generated Answer is correct. ...</explanation>
<is_correct>true</is_correct>
</content>
```